`share-privilege-change` and `share-audio-change` are two screen share events in the Zoom Video SDK for Web, both listed in the events reference of the partner-built Zoom plugin for Claude. The first fires when the share privilege changes and passes a `privilege` field of type `SharePrivilege`. The second fires when the share audio state changes and passes a `state` field that is `'on'` or `'off'`.

```typescript
client.on('share-privilege-change', (payload: {
  privilege: SharePrivilege;
}) => {});

client.on('share-audio-change', (payload: {
  state: 'on' | 'off';
}) => {});
```